Tomás builds a chemistry tutor for teenagers on Anthropic's API. His first plan is to connect the API, add nothing of his own, and assume safety is handled upstream. Then, while watching a pilot class, he sees students use the tutor in ways he had only half expected, such as drifting from coursework into personal topics.

Anthropic's guidelines for organizations serving minors ask him to do more than connect the API. An organization whose product serves minors should implement additional safety features tailored to its unique use case. The reason is that the organization is best situated to understand the specific ways its end users may interact with the product. Tomás has seen his students at work, so he should design around what he observed, for example with content filtering and with monitoring and reporting mechanisms that fit a chemistry tutor.